To follow the lifecycle of memory stores in Claude Managed Agents (beta) without polling, subscribe a webhook endpoint to three event types. A new store, including one that an Anthropic-operated process clones from a store you already have, is reported as `memory_store.created`. Archival is reported as `memory_store.archived`, and repeating the archive on the same store stays silent. Removal of a store, active or previously archived, arrives as `memory_store.deleted`.